# Preloading skills into a subagent's context (Python Agent SDK)

Some skills are wanted in a subagent's context from the moment it starts. The Python Agent SDK preloads them when their names appear in the optional `skills` list of `AgentDefinition`. Leaving a skill off that list only means it is not preloaded, since the agent can still invoke it with the Skill tool.

```python
from claude_agent_sdk import AgentDefinition

writer = AgentDefinition(
    description="Writes change summaries",
    prompt="Summarize the diff.",
    skills=["summary-style"],  # placeholder for one of your skill names
)
```